**Trading the code server-side in Python**

Keeping the ID token away from the browser means that the back end redeems the Sign in with Claude (beta) authorization code itself. This Python request sends the code, the saved PKCE verifier and a client assertion, a JWT from your identity provider returned by `client_assertion()`. `JWT_BEARER` is `urn:ietf:params:oauth:client-assertion-type:jwt-bearer`.

```python
response = httpx.post(
    f"{AUTH}/v1/oauth/token",
    json={
        "grant_type": "authorization_code",
        "code": code,
        "code_verifier": stored["code_verifier"],
        "redirect_uri": REDIRECT_URI,
        "client_id": CLIENT_ID,
        "client_assertion_type": JWT_BEARER,
        "client_assertion": client_assertion(),
    },
)
response.raise_for_status()
id_token = response.json()["id_token"]
```

Substituting it for an authentication library's token request might bypass that library's security checks. With `AUTH` set to `https://auth.claude.com`, the destination is the token endpoint, `https://auth.claude.com/v1/oauth/token`.